**Q: Is there a built-in way in Claude Code to move my Claude API code over to the newer API version, or do I have to do it all by hand?**

There is a command for it. Claude Code 2.1.307 added an `api-version` option to `/claude-api`, the skill that helps with code written against the Claude API. You run it inside a Claude Code session:

```
/claude-api api-version
```

Its job, as the Claude Code changelog puts it, is "to move Claude API code to API version `2026-10-21`". The target version is that specific date, `2026-10-21`. The command first appeared in release 2.1.307, so an older installation of Claude Code needs updating before you can use it.